**`host is on the deny list`**

A sandboxed command in Claude Code may still be refused after its host, the website or server it contacts, has been added to the allowed list. Asking Claude why can reveal the sandbox network proxy's reason: `host is on the deny list`. The block then has to be lifted at its source. Either a `WebFetch(domain:...)` deny rule exists for that host and should be removed, or the host appears in `sandbox.network.deniedDomains` and should be deleted from it.